"Do we have to bring our own encryption key, and if we want to, where does it go?" A developer at a textile mill asks this while preparing an internal dye-recipe assistant.

With Enterprise Frontier Safeguards (EFS), in beta on Claude Platform, your own key is a choice. A workspace that has none uses an Anthropic-managed key. A mill that prefers a customer-managed key follows three steps:

1. Create the key in its own key management service.
2. In the Claude Console, open the Data retention page, select **Organization** at the top, and register the key under **Encryption keys**.
3. Switch to the workspace, select the key under **Encryption key**, and save.

Step 3 is permanent, and a key turns off some features, so review the limitations of customer-managed keys before saving.